The Evernote plugin's listing in the Claude marketplace states where its actions take place and under whose permissions: "Everything happens inside your own account, under your existing permissions." The statement covers what the Evernote MCP server does once it connects an Evernote account to AI tools, which includes searching, editing and organizing notes, creating new ones and managing tasks.